Built-in mods are Claude Code features that are themselves implemented as mods, meaning plugins whose event handlers run inside Claude Code; `/diff` is one example. To see the ones your session has, run `/plugin` at the Claude Code prompt and open the **Built-in** tab. Before v2.1.333, use the **Installed** tab instead. The `mods active` line shown under the `/plugin` tabs leaves built-in mods out.